**Q: Could I text Claude Code from my phone and have it work on the actual files on my laptop?**

Yes. A Claude Code channel, an MCP server that pushes messages into your running session, can act as a chat bridge. You ask something through Telegram, Discord, or iMessage, the work runs on your machine against your real files, and the answer comes back in the same chat.

Each of these channels is a plugin that requires Bun, and you opt it in per session with `--channels`. The session must stay open for messages to arrive. Your terminal shows the inbound message, the tool call, and a confirmation, but not the reply text. Channels are a research preview, and Team and Enterprise organizations must enable them explicitly.